An auction house has bulk-generated condition summaries for an estate sale and needs to file each one under the right lot. Its import script counts lines to pair outputs with lots and assumes that every line is either good or broken.

The Message Batches API gives each result an identifier and an explicit outcome. In the Anthropic Python SDK, `result.custom_id` is the label set on the original request, and `result.result.type` is one of four values:

```python
# client is an anthropic.Anthropic() client; message_batch came from create
for result in client.messages.batches.results(message_batch.id):
    match result.result.type:
        case "succeeded":
            print(f"[{result.custom_id}] ready to file")
        case "errored":
            print(f"[{result.custom_id}] failed")
        case "canceled":
            print(f"[{result.custom_id}] canceled")
        case "expired":
            print(f"[{result.custom_id}] expired")
```

If lot numbers were used as the `custom_id` values, each summary maps straight to its lot. The `match/case` syntax requires Python 3.10 or later; on earlier versions the same four branches are written as an `if/elif` chain.